"The upload worked, so why can't my agent find the bookings?" asks a developer at a wedding-venue marketplace. Her TypeScript code uploads a CSV and logs `file.id`, then starts a session that never mentions that ID.

In Claude Managed Agents, an uploaded file is mounted into a session through the `resources` array of `client.beta.sessions.create`. An entry gives the type `"file"`, the ID from the upload and a `mount_path`, the path at which the file is mounted:

```typescript
const session = await client.beta.sessions.create({
  agent: { type: "agent", id: agent.id, version: agent.version },
  environment_id: environment.id,
  async_tools: { type: "enabled" },
  resources: [{ type: "file", file_id: file.id, mount_path: "/data.csv" }],
});
```

The array travels alongside `agent`, `environment_id` and, in this example, `async_tools: { type: "enabled" }`. The agent and the environment both exist before this call, and `file` is the result of `client.beta.files.upload`.